**The settings worked on the other agent**

Kenji's research agent on the Claude API handles long sessions well, so he copied its context settings to a new coding agent. The coding agent now loses track of details it needs.

Context-management settings don't transfer between use cases. Both agents might use compaction, which summarizes the conversation when it gets long, but the `instructions` string that works for one won't work for the other. The same is true of thresholds for tool-result clearing, which drops old re-fetchable tool output, and of what the model is guided to write to `/memories` with the memory tool.

Different use cases get different value from the same primitive depending on parameters and prompts. Kenji should write fresh `instructions` for the coding agent, experiment with its clearing thresholds and memory guidance, and compare the runs on coding tasks.